**Sandbox pods still running after the scale-down**

Existing sandbox pods don't exit when you cut off new sandboxes ahead of a self-hosted Claude Managed Agents database restore on Kubernetes, so any suspect one has to be stopped by itself. The cutoff is done by scaling each `cma-dispatcher` Deployment to 0, or, with Docker Compose, by stopping the `sandbox` service. Workers and client applications get stopped too. A deployment tool such as Argo CD can undo all of this through automated sync, so that sync stays off until the system is fully running and the tool's source agrees with the deployed state.